Three things stand between a Claude API request and the first output token in a long conversation: uploading the conversation, the API handling it, and the model processing the prompt. The upload covers the whole conversation on every call, and the API goes through all of it again before the model begins. Only the third item, the model re-reading a prefix it has already seen, is what prompt caching spares.